**Q: Apart from benchmark scores, what did Lokalise notice about the way Claude's translations read?**

Lokalise found that Claude delivered more natural and context-aware outputs. According to the case study on claude.com, that led to higher acceptance rates and less post-editing effort for translators, meaning less work correcting AI output. Etgar Bonar, CMO at the localization platform, tied the assessment to a specific version: "When we tested Claude 3.5 Sonnet, the results were clear—it was the most accurate model we'd evaluated, particularly for handling nuanced content and maintaining proper context for several language pairs." A language pair is a combination of source and target languages, such as Japanese to English. His claim covers the models that Lokalise had evaluated.